# Decision guide: domain, single sign-on, or routing rule in Claude for Government?

Claude for Government finds a person's tenant from their email domain, sends them to the agency's identity provider, and uses routing rules to choose their organization. The message that a person reports tells the tenant administrator which of these needs attention.

**Did they see "We couldn't find an organization for that email."?** Look at the domain. It is not a verified domain of any active tenant, so verify it under Domains. If every person gets this message, Anthropic may not have finished setting up the tenant, because until then everyone sees it. When no administrator can sign in, contact the Anthropic representative.

**Did they see "Single sign-on isn't configured for your organization yet."?** The domain is fine: it is verified. What's absent is a connected identity provider, so connect single sign-on. Primary Owners and tenant administrators can use the emailed link.

**Did they see Signed in with a different account?** The provider returned an address other than the one typed. The person may continue as the returned address. If sign-in then finds no organization, choose between two repairs: verify the returned address's domain, or correct the address that the provider sends.

**Did they see Almost there, with "You signed in successfully, but you haven't been added to an organization yet."?** The identity provider signed them in, so look at the rules. No rule matched, or the rule's organization is deactivated. Find the person under **Rejected sign-ins** on the Identity and access page and add a rule that covers them.